# Worked Example: An nf-core RNA-seq Run That Needs Four Fixes

This hypothetical case applies the advice in the troubleshooting reference of the nextflow-development skill, part of the bio-research plugin in Anthropic's knowledge-work-plugins repository.

**First attempt.** A researcher's RNA-seq run ends with exit code 1. The reference classes that code as a general error and directs the reader to `.nextflow.log` for details. Suppose that the log shows a "No such file" error. The researcher rewrites the samplesheet, the list of inputs, with absolute paths and verifies that the files exist:

```bash
ls /path/to/file
```

**Second attempt.** Now the index for the STAR aligner fails. Most nf-core pipelines retry on their own with 2x and then 3x resources before failing, according to the reference. Two remedies are listed for this failure, more memory or a pre-built index:

```bash
--max_memory '64.GB'
--star_index /path/to/star/
```

The researcher has no pre-built index and chooses the first line.

**Third attempt.** Strandedness detection fails, so the value has to be specified explicitly. Of the common values `forward`, `reverse` and `unstranded`, suppose that `reverse` fits the library:

```bash
--strandedness reverse
```

**Fourth attempt.** The run gets through alignment, but the alignment rate is low. The researcher verifies that the genome matches the species, checks FastQC for adapter contamination and then tries a different aligner:

```bash
--aligner hisat2
```